# Lab Exercise: Comparing `auto` and `standard_only` with the Claude Python SDK

In this lab you send one prompt twice to Claude Opus 4.8 through the Messages API, changing only the `service_tier` parameter, and compare the tier reported for each call. Service tiers are a legacy Claude API feature.

**Background.** Standard is the default service tier for all API requests. It is intended for piloting as well as scaling everyday use cases, and it gives best-effort availability because its requests are prioritized alongside everyone else's. Priority Tier is committed capacity that only organizations with an existing commitment can use.

**Procedure.** Run this script:

```python
import anthropic

client = anthropic.Anthropic()

for tier in ["auto", "standard_only"]:
    message = client.messages.create(
        model="claude-opus-4-8",
        max_tokens=1024,
        messages=[{"role": "user", "content": "Hello, Claude!"}],
        service_tier=tier,
    )
    print(tier, message.usage.service_tier)
```

Each printed line pairs the value you requested with the tier that was assigned. The second item comes from the `service_tier` field of the response's `usage` object, which is the place to look whenever you need to know how a request was actually handled.

**Expected observations.** If your organization has a commitment for `claude-opus-4-8` with capacity to spare, the `auto` line should show `priority`. The `standard_only` line will not, because that value restricts the request to standard tier capacity and leaves the Priority Tier allocation untouched. Without a commitment, neither call can be assigned Priority Tier.

**Extension.** Delete the `service_tier=tier` argument and run the script again. Both calls now follow `"auto"`, the parameter's default: Priority Tier capacity if available, your other capacity if not.